An engineer building a travel itinerary planner has opted in to live text on a session stream, but his handler crashes because it reads the message ID from the same field on every preview event.

In Claude Managed Agents (beta), the two preview events carry the ID in different places. `event_start` announces the upcoming message at `event.event.id`, while `event_delta` names it in `event.event_id`. The Python SDK helper `accumulate_managed_agents_event` takes `None` for a start and the stored snapshot for a delta, and results are saved only when they are not `None`. Here `previews` is a dictionary keyed by event ID, and `stream` was opened with `event_deltas=["agent.message"]`.

```python
for event in stream:
    match event.type:
        case "event_start":
            snapshot = accumulate_managed_agents_event(None, event)
            if snapshot is not None:
                previews[event.event.id] = snapshot
        case "event_delta":
            preview = accumulate_managed_agents_event(
                previews.get(event.event_id), event
            )
            if preview is not None:
                previews[event.event_id] = preview
                print("".join(block.text for block in preview.content))
```